Claude Opus 4.8 drafts maintenance schedules in a building-management app, and its developer planned for Claude Opus 5.6 to supply the strategy. Her workspace doesn't meet the data retention requirement that Opus 5.6 carries, so those requests fail. She assumes the main model has to be replaced as well.

It can stay. With the advisor tool (beta) on Claude Platform, the executor is the top-level `model` and the advisor is the `model` inside the tool definition. Claude Opus 5.6 is a Covered Model: it needs 30-day retention, also when advising, unless the organization qualifies for zero data retention with it. Claude Opus 5.5 is the substitute. It falls outside the Covered Models, and every executor that accepts Opus 5.6 as advisor accepts Opus 5.5. She sets the advisor's `model` to `claude-opus-5-5` and leaves `claude-opus-4-8` as the executor.